**Q: I've automated plenty of jobs before. For a Claude Code routine, the only real design choice is what sets it off, right?**

That covers one of three. The abstract of Anthropic's Code with Claude session on proactive agent workflows says that three kinds of decisions lie behind any routine: trigger, context, and steering. What sets a routine off corresponds to the trigger, and context and steering are listed alongside it as decisions of their own.

Routines are the feature that the abstract describes as making Claude Code a proactive teammate, one that reads your repo and opens a pull request before you have opened your laptop. Attendees are told they will learn "the trigger, context, and steering decisions behind any routine."